"Reference implementation in Tier-1 SDKs" is one of the active work items of the Tasks and Events Working Group for the Model Context Protocol (MCP). The group describes reference implementations as SDK components that demonstrate server-initiated notifications and client-side callback handling. Its charter gives this item the target date "End April" and lists no status for it. The champion is recorded as TBD, so no person is named for the work yet.